A board-game café has a rules helper that sends Claude the same long rulebook with every question. Questions at a table come about twenty minutes apart, and Anouk wants the rulebook to stay cached across those gaps.

The Claude Messages API lets her mark the block with `cache_control`. Setting its `type` to `"ephemeral"` creates a cache control breakpoint at that content block. The optional `ttl` field gives the breakpoint's time-to-live and accepts two values: `"5m"` for 5 minutes and `"1h"` for 1 hour. Leaving `ttl` out gives `5m`, which is shorter than the pauses at Anouk's tables, so she picks the hour:

```json
{
  "type": "text",
  "text": "(rulebook text)",
  "cache_control": {"type": "ephemeral", "ttl": "1h"}
}
```

A setting such as thirty minutes is not available, because `"5m"` and `"1h"` are the only listed values.